**Finding where a Slack channel's setting comes from**

Six settings of a Claude Tag Slack channel can be traced to their origin through the Anthropic Terraform provider: `enabled`, `environment_id`, `guest_policy`, `instructions`, `model` and `reply_mode`. The origin is a settings level, meaning the channel or one of the levels above it. In the `anthropic_beta_claude_tag_slack_channels` data source, the answer sits in each item's `sources` block, which is read-only and has one member named after each of those settings.

```text
items.sources.enabled
items.sources.environment_id
items.sources.guest_policy
items.sources.instructions
items.sources.model
items.sources.reply_mode
```